The shopping backend interface in Claude for commerce, an open-source blueprint for commerce agents on Claude, is the single connection between the shopping agent and a business's systems. A developer implements it over the catalog, cart, preferences, order, policy, and fulfillment services. With it in place, the agent answers order, delivery, return, and policy questions from the business's own order and policy systems. None of its methods places an order or moves money.